A vacation rental manager asks what nightly prices would make sense for next month. He is still thinking it over and has not chosen anything, so he wants numbers to look at and the reasoning behind them.

The pricing-promotions skill of the merchant agent in Anthropic's anthropics/commerce-agents repository specifies how such advice is delivered. A rate recommendation the operator has not picked yet goes out as figures in `present_metrics`, with the drivers in Claude's text. The drivers are what the recommendation rests on; for date-bound rates, the skill points to occupancy or sell-through pace for those dates and the dates or days-out figure behind each range. The manager sees the suggested rates as figures through `present_metrics` and reads the explanation for them in the written reply.